# Worked example: narrowing down connector errors in the Claude developer portal

Priya maintains a ticketing connector, a remote MCP server listed in the Claude connector directory. One morning its health badge at claude.ai/directory/manage reads **Worth a look**, the status for request errors above 2% of tool calls. She knows the metrics are in beta and may trail reality by up to 24 hours, since they're computed once a day.

**Step 1: when and what kind.** She starts with the error breakdown, which has a 1-day, a 7-day, and a 30-day window. A 1-day rate far above the 30-day rate tells her the trouble is recent. Each window also lists total calls, the HTTP 4xx and 5xx rates, and the most frequent error types, and it separates tool errors (results marked `isError: true`) from request errors (failures such as timeouts or 5xx responses). In her case request errors account for the rise.

**Step 2: which tool.** The Usage by tool table covers her 15 busiest tools by call volume. Its columns are 7-day calls, overall error rate, and tool-result error rate. No single tool stands out. She notes the table's blind spots: a sixteenth tool wouldn't be listed, and neither would a tool with fewer than 5 calls.

**Step 3: which client.** In the Usage by product table, which groups 7-day calls by originating Claude product, only the Cowork row is elevated. When one product alone has a high error rate, the cause may be on Anthropic's client side instead of in the author's server.

**Conclusion so far.** The errors are recent, occur at the request level, are spread across tools, and are concentrated in one product. Priya records a client-side issue as a possible cause and checks her own server logs before changing any code.